"Confirm Media Subscription/Gating" is step 6 of the RTMS 5-Minute Preflight Runbook in the partner-built Zoom plugin of anthropics/knowledge-work-plugins. It asks three things of a Zoom RTMS integration. The media types it requests should match its processing path, media packets for inactive sessions should be rejected or ignored, and a pipeline status endpoint should be exposed for observability. The runbook says this avoids silent packet handling when the lifecycle is not active.